# Configuration review: a custom connector for a Claude Team plan

An Owner on a Claude Team plan drafted these settings for a custom connector, which adds a remote MCP (Model Context Protocol) server by URL. Members are meant to work under their own accounts on the server.

```
Server URL:           https://mcp.example.com/sse
Sign-in:              No sign-in
Request header:       x-api-key = <one service account key>
Advanced > Transport: changed by hand
Auto-connect:         planned for this dialog
```

**Sign-in.** With **No sign-in**, anyone who has access to the server URL can use the connector.

**Request header.** A header credential suits a service that takes one fixed credential, like an internal tool or a service account. On Team and Enterprise plans everyone in the organization would use this same key, which conflicts with the goal of personal accounts. Switch to **OAuth**.

**OAuth client.** After the switch, this setting appears; keep what Claude selects unless the server's documentation says otherwise. If the selection is **Automatic registration (DCR)**, also labeled **Register automatically**, Claude will use Dynamic Client Registration to register OAuth clients with the server as users connect. Most servers work with it, and the server gains client registrations over time.

**URL and transport.** The `/sse` ending selects the older SSE transport. The **Advanced > Transport** setting, in dialogs that have it, should be changed only on instruction from the server's documentation, so undo the manual edit unless that documentation asks for it.

**Auto-connect.** This option lets members connect without signing in themselves and exists only where the dialog offers it. Its setup happens after the connector is added, so schedule that as a later step.